A climbing gym's membership bot prints token usage, but only for the last request of each question, so lookups made earlier in the exchange never appear. The bot is a Python tool loop on the Claude API with `claude-opus-5-6` and adaptive thinking. Here `send()` makes one API request, and `run_tools()` is the gym's own helper that builds the `tool_result` blocks.

The fix is a per-turn report. Both counters start at zero inside `ask()` ahead of `while True:`, grow right after each request, and print once the loop ends.

```python
def ask(question: str) -> None:
    messages.append({"role": "user", "content": question})
    output = thinking = 0
    while True:
        response = send()
        output += response.usage.output_tokens
        if details := response.usage.output_tokens_details:
            thinking += details.thinking_tokens
        messages.append({"role": "assistant", "content": response.content})
        if response.stop_reason != "tool_use":
            break
        messages.append({"role": "user", "content": run_tools(response)})
    print(f"Turn: {output} output tokens, {thinking} for thinking")
```

Because the counters reset on each call, every question gets its own line.